Typed requests, typed errors, and an async client describe the Claude API package for Rust. Anthropic publishes it on crates.io under the name `anthropic`; it is still in beta, and `0.5.0` is the latest version. Cancellation through a context, together with functional options, describes the package for Go. That one is Anthropic's Go SDK, found at the path `github.com/anthropics/anthropic-sdk-go/v2`, whose latest version is `2.27.0`.